**How can a Managed Agents client handle several tool calls at once, and cancel an approval prompt if someone else answers first?**

Give each piece of work its own `AbortController`. The TypeScript reference loop for Claude Managed Agents (beta) keys tasks by step (confirm or run) plus call ID, so calls are answered side by side. After every streamed event, it compares the needed `steps` with its `tasks` map:

```typescript
for (const [key, task] of tasks) {
  if (!steps.has(key)) task.abort();
}
for (const [key, start] of steps) {
  if (tasks.has(key)) continue;
  const task = new AbortController();
  tasks.set(key, task);
  start(task.signal).catch((error) => {
    if (task.signal.aborted) return;
    console.error(error);
    process.exit(1);
  });
}
```

When another client allows a call, its confirm step is no longer needed and the open prompt is aborted. All tasks are aborted when the loop ends. A failure in a task that wasn't aborted exits the process.